Whenever the ticketing server turns down one request, Fatima's help-desk assistant abandons the whole question, even though Claude asked for two other lookups in the same turn. She wants the rest to run and Claude to hear what went wrong.

The Python MCP (Model Context Protocol) SDK, 2.4.0 or higher, raises `MCPError` from `call_tool` when a call doesn't go through. The Python client in the MCP client tutorial (2026-07-28 version) catches it, records a failed `tool_result` for that call and moves on to the next one rather than ending the query. The block cannot be skipped, because every `tool_use` request from Claude still needs a matching result.

```python
try:
    result = await self.client.call_tool(tool_use.name, tool_use.input)
except MCPError as error:
    tool_results.append(
        {
            "type": "tool_result",
            "tool_use_id": tool_use.id,
            "content": f"Tool call {tool_use.name} failed: {error}",
            "is_error": True,
        }
    )
    continue
```